Why won't a self-hosted Claude Managed Agents server take a vault credential whose type is `environment_variable`? Acceptance of that credential type is off by default, because it shares a switch with egress gateway support. The server accepts such credentials only after you turn the gateway on by changing `egress.gateway_enabled` from its default, `false`, to `true`. Enabling it also makes `egress.gateway_key_file`, `egress.ca_cert_file`, and `egress.gateway_proxy_address` required.